**Q: I assumed the Claude Academy course for Google Cloud was lessons only, with nothing to check what I learned. Is there any testing, or anything to show I finished?**

There is both. "Claude on Google Cloud" on Claude Academy contains 9 quizzes. Each of the eight topic modules closes with its own quiz, for example "Quiz on accessing Claude with the API", "Quiz on prompt evaluation" and "Quiz on agents and workflows". The ninth is the "Final assessment quiz", which comes after the last topic module. The course outline then lists a completion badge as its last item, following the final assessment.